# Test plan for a service that generates Managed Agents tool configs

The service under test builds the `web_search` and `web_fetch` entries of `agent_toolset_20260401` for Claude Managed Agents. Each case names an `allowed_domains` or `blocked_domains` value and the platform's expected answer at agent create. A rejection is a 400 `invalid_request_error`.

**Group A: list shape**
- Field omitted, or `null`: accepted, with no restriction.
- `[]`: rejected. An empty list is not a way to say "unrestricted".
- One domain, and 64 distinct domains: accepted as far as count goes.
- 65 domains: rejected.
- An entry longer than 255 characters: rejected, since entries run from 1 to 255 characters.
- `["example.com", "example.com"]`: rejected as a duplicate.

**Group B: hostname form**
- `EXAMPLE.com` and `example.com/`: accepted, because matching ignores case and a single trailing slash.
- `https://example.com`, `example.com:443`, `*.example.com`: rejected for the scheme, the port and the wildcard.
- A name with non-ASCII characters: rejected until converted to `xn--` Punycode.

**Group C: names that can never be listed**
- Any IP address, in any form.
- `com` and `co.uk`, which are a bare TLD and a registry suffix.
- `intranet`, a single-label name, and `localhost`.
- One host for each of the endings `.localhost`, `.local`, `.internal`, `.localdomain` and `.invalid`.

**Group D: late failure**
Passing groups A to C does not settle the matter for a running session. The session checks the configuration once more when it first initializes the web tool. If a setting accepted earlier has become invalid, the session emits `session.error`, goes `idle` and makes no retry. Feed the client a simulated `session.error` and assert that it raises an alert instead of waiting for the session to recover.